**Q: All our model traffic goes through an internal gateway. Can an agent scaffolded with commerce-builder use it?**

It can, on one condition: the gateway must serve `/v1/messages` with streaming. A gateway is one of three answers that the `/scaffold-commerce-agent` interview accepts for how the commerce agent's requests reach the model. The other two are the Anthropic API, which is the default if you skip the question, and a cloud platform. For a cloud platform, `docs/deployment.md` in the `anthropics/commerce-agents` repository gives the client class and the model ids. Whichever you pick, the client class and model ids appear in the plan that the command plays back before code is written.